# Questions and answers: what happens to files and data in Claude Desktop v7.37095.0

The answers describe changes in the release of 2026-11-24.

**Where does a Code session with no folder put its files?**
In third-party (3P) deployments, the release added such sessions, and the app makes a private folder for each one.

**When is that private folder deleted?**
It depends on what deletes the session. After a person deletes it, the app removes the folder and its files usually a week or more later, even if `codeSessionRetentionDays` is shorter. When `codeSessionRetentionDays` deletes the session, the files usually go at once. The release also added a warning before deleting a session with no folder, naming the files that would be lost.

**Does Rewind always bring files back?**
No. If `fileCheckpointingEnabled` is `false` in Claude Code's managed settings, local Code sessions save no file snapshots, and Rewind restores only the conversation.

**Can a plugin's saved data disappear?**
Yes, in local Code sessions of 3P deployments. Plugins from marketplaces with auto-update on in Claude Code began updating automatically, and a withdrawn plugin can be removed with its saved data. Updated hooks and MCP servers run from the next session without asking. `allowedPluginMarketplaces` entries aren't affected.

**Did Windows profile data move?**
Only new 3P profiles are affected. They use `%LOCALAPPDATA%\Claude-3p`, outside the app package, on Windows 10 (21H2 and later) and Windows Server 2022, except in the Microsoft Store version.

**Why did `rsync -H` into a Cowork connected folder bring fewer names?**
Shell commands refuse new hard links there. `rsync -H`, `cp -a`, `tar x` and `mv` report an error and bring one name per hard-linked file, while `ln`, `cp -l` and `git clone --local` fail. Copy instead of linking.